**Recent errors**, **Enforce verdicts**, **Mode**, **Requests inspected (%)** and **Who is inspected** make up, together with your AI security server's rules, the troubleshooting list for the beta file checks in Inference hooks (Claude Enterprise). Work through them when you are enforcing verdicts and a file that your rules deny still goes through. For example, **Mode** left on **Shadow mode** means a deny blocks nothing, and files outside the sampled percentage proceed without inspection.